An industrial parts distributor has 340,000 terse supplier descriptions that Claude should rewrite into readable catalog text. The developer's plan is four uploads sent back to back: three of 100,000 items and one of 40,000. The organization is on the Build usage tier.

The Claude Message Batches API suits the job, but the fourth submission has to wait. On the Build tier, the API allows 100,000 batch requests per batch, 300,000 batch requests in the processing queue, and 2,000 requests per minute. A batch request is one part of a Message Batch, here one description.

Three full batches take up the whole queue allowance of 300,000. A batch request leaves the queue once the model has successfully processed it, so the last batch fits after 40,000 have been processed. Sending it to a different model doesn't help, since batch limits are shared across all models.